The consumer/retail/marketing overlay in the launch-review skill of Anthropic's product-legal plugin (claude-for-legal repository) lists regimes for Claude to surface on launches in that sector. It names FTC Act § 5, the Made-in-USA rule, the Green Guides, CAN-SPAM, TCPA (with Shaken/Stir for calls) and state sweepstakes/promotions law. For auto-renewal it lists ROSCA, CA ARL, and NY GBL § 527-a for consumers or GOL § 5-903 for B2B services, with a note to verify which applies.